**Is a SPIFFE ID the same thing as a JWT-SVID? Also, are Idira and CyberArk two competing vendors?**

No on both counts. A SPIFFE ID is the identity assigned to a workload. A JWT-SVID is the credential that carries it: a short-lived JSON Web Token (JWT), where SVID stands for SPIFFE Verifiable Identity Document. Idira is the company formerly called CyberArk, so there is one vendor under two names. Its Secrets Manager product includes a SPIFFE implementation called Secure Workload Access (SWA), which gives a workload its SPIFFE ID and issues the JWT-SVID. For the Claude API, the JWT-SVID is what the workload exchanges for an Anthropic access token through Workload Identity Federation.